**Q: What's in a code execution output block? Claude Messages API.**

Two fields. `CodeExecutionOutputBlock` has a `type` whose value is `"code_execution_output"` and a `file_id`, which is a string. Its counterpart, `CodeExecutionOutputBlockParam`, has the same pair: `type: "code_execution_output"` and a string `file_id`. On `CodeExecutionOutputBlock`, `type` is also listed with the default `code_execution_output`.

Don't confuse these with the similarly named bash types in the same API. `BashCodeExecutionOutputBlock` and `BashCodeExecutionOutputBlockParam` also carry a `file_id` string, but their `type` is `"bash_code_execution_output"`.